**Printing only the words of a reply from Foundry**

Leila is a biology lab technician who is new to Python. Her script asks Claude for a greeting through her institute's Foundry resource, and she wants only the words of the answer on screen. She has been converting the whole returned object to a string and trimming it by hand.

With the Anthropic Python SDK's Foundry client, `AnthropicFoundry`, the message returned by `client.messages.create` holds its content as blocks in `message.content`, and each block has a `type`. Leila loops over the blocks, checks for the type `"text"`, and prints `block.text`:

```python
from anthropic import AnthropicFoundry

client = AnthropicFoundry(api_key="...", resource="my-resource")

message = client.messages.create(
    model="claude-sonnet-5-6",
    max_tokens=1024,
    messages=[{"role": "user", "content": "Hello!"}],
)

for block in message.content:
    if block.type == "text":
        print(block.text)
```

The `if` line ensures that `block.text` is read only from text blocks.